`open_outages` and `blocked_safety_unknown` are required integers in the downtime part of the claude-for-manufacturing pulse day record. `open_outages` counts outages still open at the day's end. Their minutes are null, not 0, and they sit outside the downtime total. `blocked_safety_unknown` counts diagnosis records held out for a missing `safety_flagged`, and those records stay outside every ranking, total and price.

```yaml
open_outages: 0
blocked_safety_unknown: 0
```